**I'm new to administering Claude Desktop. It comes with skills and workflows already bundled in, and I'd like them off on the machines I manage. How do I do that?**

Set `disableBundledSkills` to `true`. This boolean managed configuration key disables bundled skills and workflows, and it first shipped in Claude Desktop v1.15962.0, released on 2026-06-25.

The key has two spellings, depending on how you deliver settings. With MDM, meaning plist or registry deployment, the name is simply `disableBundledSkills`. If you use a local JSON file or bootstrap remote configuration, place it under `workspace`:

```json
{
  "workspace": {
    "disableBundledSkills": true
  }
}
```